**First time using the Python SDK with Claude Managed Agents. What does a minimal "follow this subagent until it pauses" script look like?**

Open the subagent's session thread stream as a context manager and match on each event's type. Session threads are in beta, and the methods live under `client.beta.sessions.threads`. With `session` as your session and `thread` as the subagent's thread:

```python
with client.beta.sessions.threads.events.stream(
    thread.id,
    session_id=session.id,
) as stream:
    for event in stream:
        match event.type:
            case "agent.message":
                for block in event.content:
                    if block.type == "text":
                        print(block.text, end="")
            case "session.thread_status_idle":
                break
```

The `agent.message` case prints only text blocks from `event.content`. The loop breaks on `session.thread_status_idle`, which means the agent is awaiting input. Earlier events aren't replayed on this stream, so anything sent before you connected won't print.